**Showing hidden minor findings in a Claude Code review**

Minor findings may be absent from a code review run through `claude -p` or VS Code on Opus 5.5 or Fable below max effort. That is by design since Claude Code 2.1.352, which set reviews under those conditions to search for missed bugs while hiding the minor items. To see them, pass `--include-nits` or `--include-pre-existing` to the `/code-review` command.

```
/code-review --include-nits
```